**How workspace setting changes appear in the compliance activity feed**

A newly created workspace rate limit shows up in the Claude Compliance API activity feed under the same type as an edited one, `platform_workspace_rate_limit_updated`. Removing the limit produces `platform_workspace_rate_limit_deleted`. If the zero data retention override is turned on for a workspace, the activity carries the type `platform_workspace_inference_data_retention_enabled`. An update to the workspace itself is logged as `platform_workspace_updated`. To retrieve only these events, name them in the `activity_types[]` query parameter of `GET /v1/compliance/activities`.

```
GET /v1/compliance/activities?activity_types[]=platform_workspace_updated&activity_types[]=platform_workspace_rate_limit_deleted
```